**Questions and answers for a founder considering "The Founder's Playbook: Building an AI-Native Startup"**

*Which parts of a startup's life does this guide cover?*
It covers Idea, MVP (minimum viable product), Launch, and Scale. The guide, which is published on claude.com, treats these as the four core stages of the startup journey and remaps them for a world in which AI is changing how startups get built.

*Does it deal only with building the product?*
No. The playbook examines each stage with AI at the core of two kinds of development, technical and organizational.

*Are tools discussed stage by stage?*
Yes. The guide sets out to examine "what the right tools are for each phase," and it pairs that with a look at how founders using these tools are compressing their timelines.

*What does it say about founders who cannot code?*
According to the playbook, founders with no history of writing code, not even a single line, are already shipping production applications.

*How does it view very small teams?*
The playbook claims that their standing has changed. Its example is the lean 10-person unicorn, meaning a startup with ten people and a valuation of at least a billion dollars. In the guide's account, such a company used to be a scrappy underdog story and is now a deliberate plan of action.

*How long is it?*
The listed reading time is 85 minutes.